**Run the self-test through the production path**

The `drop_block_probe.py` self-test confirms that the Claude API reports a deliberately broken conversation on preserved-thinking models such as Claude Fable 5.2, where thinking blocks are bound to the history before them. Run it through the same network path that production requests use. A gateway or proxy sitting between the harness and the API can strip the `anthropic-beta` header or the `block_binding` field, and a test that bypasses that layer would not reveal the loss.